**Run in background** is an action in the Claude Code VS Code extension whose timing depends on what it's attached to. For a subagent, meaning an agent that Claude spawned from the main conversation, the action appears as soon as Claude starts waiting for it. Under a command, it appears after about two seconds. By default in VS Code, most subagents don't show the action.